**1568×882 does not fit a standard-tier Claude model**

Reducing a 1920×1080 screenshot until its width equals the standard tier's 1,568 px maximum produces 1568×882. That size costs 56 × 32 = 1,792 visual tokens (28×28 pixel patches), above the tier's 1,568-token budget, so Claude never processes it at those dimensions. The size Claude uses is 1456×819, at 52 × 30 = 1,560 tokens. Converting coordinates from the wrong size throws all of them visibly off target. The dependable way to get the number is Anthropic's reference resize implementation, which tests the edge limit and the token limit at once.